`${CLAUDE_PLUGIN_ROOT}` is recommended by the plugin-dev plugin's command-development skill for four reasons. The variable, which resolves to a Claude Code plugin's absolute path, works across all installations. It is portable between systems. It removes the need for hardcoded paths in command files. The skill also calls it "Essential for multi-file plugins", since their commands refer to scripts, configuration and templates inside the plugin.